A small-business owner has footage for a product video and has been told it needs color grading, a term she has never met. She doesn't know what to ask or what a good result looks like.

The author of "A field guide to Claude Fable 5" suggests a blind spot pass: asking Claude to find and explain one's unknown unknowns, the things one hasn't considered at all. It suits unfamiliar work, such as a feature in a new part of a codebase or iterating on a design, where earlier work and potholes are also unknown. The author uses the literal words "blind spot pass" and "unknown unknowns," and says context on who you are and what you know is usually important.

One example prompt fits her case: "I don't know what color grading is but I need to grade this video. Can you teach me to understand my unknown unknowns about color grading, so that I can prompt better?"